A 403 response to a request that sets up a Slack channel for Claude Tag can correspond to any of four endpoint-specific codes, so the status needs to be read together with `error.details.error_code`. On the beta endpoint `POST /v1/organizations/claude_tag/slack_channels`, that field can hold `organization_level_scoped_api_key_required`, `compliance_configuration_restricted`, `claude_tag_writes_not_enabled` or `api_key_scope_missing` when the status is 403.